**Porting my Managed Agents event reader from Python to TypeScript. What replaces the `with` block and `match`, and is there anything to watch for?**

In TypeScript you `await` the stream, pass events to `send` inside an object, and read with `for await` and a `switch`. The trap is `break`: inside `switch (event.type)` it leaves only the switch. Label the loop so that `break loop` exits the whole thing:

```typescript
const stream = await client.beta.sessions.events.stream(session.id);
await client.beta.sessions.events.send(session.id, {
  events: [{ type: "user.message", content: [{ type: "text", text: task }] }],
});
loop: for await (const event of stream) {
  switch (event.type) {
    case "session.status_terminated":
      break loop;
  }
}
```

Use plain `break` for cases that should keep reading, such as `workflow_run.created` in a Managed Agents (beta) session with dynamic workflows.